**When prompt engineering alone does not finish the job**

Rewording a prompt cannot make an oversized legal document fit into Claude's context window. For such a document, and for several related documents that need one joint summary, the text has to be summarized in chunks and the chunk summaries combined afterward. A shorter agreement that fits in one Claude API request can skip the chunking, although running it anyway often brings back important points that the single-summary approach left out. This advanced option for complex scenarios, shown in Anthropic's example with Claude Opus 5.6 as the default model, is named meta-summarization.